**`outputStyle` in the TypeScript Agent SDK**

`outputStyle` activates an output style, but it is not a field of the `Options` object that the TypeScript Agent SDK's `query()` accepts. It belongs in settings. Put it inside the inline `settings` object, which is an `Options` property, or write it in a settings file. In the code below, `styleName` is a string naming the output style to activate.

```typescript
const options = { settings: { outputStyle: styleName } };
```